The Claude Files API keeps an uploaded file until one of two things happens: the file is deleted, or its expiry is reached. Expiry is optional and is chosen at upload with the `expires_in_seconds` parameter. A file uploaded without that parameter persists until someone deletes it, so its `file_id` can be reused across many Messages API requests in the meantime.